# Cox Communications and AI: A Timeline

Cox Communications president Mark Greatrex and Head of AI Eric Pace described the company's path to AI in a Q&A that Anthropic published on June 25, 2026. Only some of the stages carry dates.

**Early groundwork.** When Greatrex arrived at Cox as chief marketing and sales officer, the company was focused on data, on marketing and sales science, and on return on investment (ROI).

**Machine learning in operations.** Cox then applied machine learning to network management, to real-time decisioning for revenue growth, and to retention. Greatrex credited this work with building the capability to embrace AI early.

**2024.** The company created its Center of Excellence for AI, which Pace leads. Greatrex asked it for three things: AI that accelerates profitable revenue growth, which he called the company's number one priority; AI that step-changes customer experience; and AI that takes real cost out of operations.

**Claude Code before other Claude products.** Cox rolled Claude Code out across the enterprise before anyone had access to Chat or Cowork. Pace said many employees had been building their own agents on other platforms, and that once they learned Claude Code was available they rebuilt those workflows in it.

**As of June 25, 2026.** Pace said Cox was "on our way to 2,500 Claude Code users and climbing." More than half were outside engineering, including business staff building agents for themselves.

**Under construction at that date.** On top of its existing Claude-backed multi-agent systems, Cox was building what Pace called its most ambitious piece, an agentic system that can carry a whole sales segment from the first signal to a closed order.